A travel-itinerary service claims agent sessions in Python and now has to tell each new container which session it serves. The developer needs the exact variables.

With the Python SDK poller for self-hosted Claude Managed Agents (beta), three values come from the claimed work item: `work.id`, `work.data.id` (the session ID) and `work.secret`, the per-session credential, with an empty string as fallback. Two more come from the host: `ANTHROPIC_ENVIRONMENT_ID`, and `ANTHROPIC_BASE_URL`, which is forwarded only when set there.

```python
import asyncio
import os

SANDBOX_ENV = (
    "ANTHROPIC_ENVIRONMENT_ID",
    "ANTHROPIC_WORK_ID",
    "ANTHROPIC_SESSION_ID",
    "ANTHROPIC_WORK_SECRET",
    "ANTHROPIC_BASE_URL",
)


async def launch_container(work) -> None:
    env = os.environ | {
        "ANTHROPIC_WORK_ID": work.id,
        "ANTHROPIC_SESSION_ID": work.data.id,
        "ANTHROPIC_WORK_SECRET": work.secret or "",
    }
    forward = [arg for name in SANDBOX_ENV for arg in ("-e", name)]
    launcher = await asyncio.create_subprocess_exec(
        "docker", "run", "--rm", "--detach", *forward, "your-image", env=env
    )
    await launcher.wait()
```

Only the five names given with `-e` enter the container. Another launcher can replace `docker run`.